`restart` is an action of the Anthropic-defined `bash_20250124` tool, whose contract describes a persistent shell session. Anthropic's orchestration mode example (Claude API, Python SDK, `claude-opus-5-6`) only acknowledges it, in the function `handle_bash_block`:

```python
if block.input.get("restart") is True:
    return "Shell restarted.", False
```

Nothing is actually restarted, because the example starts a fresh subshell for every call and keeps no session between them. For production use, back the tool with a long-lived shell so that `restart`, the working directory and the environment behave as documented.